**Server-paused scripts: primary thread versus subagent thread**

A server pause of scripts happens when the agent has a lot of unread output, and it can occur after a non-budget stop in Claude Managed Agents (beta) with async tools. The primary thread then stays `running` until your message or interrupt, unless a call waits on you. A few hours with neither bring a `session.error` event and an idle event with `retries_exhausted`. On a subagent's thread the server ends the paused scripts instead, as it does on the primary thread after an `exhausted` error from outside a model request.